After `retries_exhausted` from a failed restart, a thread's open scripts last only until its next run. In Claude Managed Agents (beta) with async tools, this idle reason follows an `exhausted` error from outside a model request (a `session.error` event with `retry_status` type `exhausted`) that came after you answered the last waiting call, or as the server resumed work on a `running` thread. When the thread next runs, the server ends all of its open scripts, including any that wait on you.